**Where do I add our bucket and key for Enterprise Frontier Safeguards?**

*New to the Claude Console here. We have access to EFS, but I can't find where the cloud resources go. Does Anthropic generate our key somewhere?*

Both resources for Enterprise Frontier Safeguards (EFS, in beta on Claude Platform) are added on the Data retention page of the Claude Console, at platform.claude.com/data-controls/retention. At the top of that page, choose **Organization**.

If you want to use your own key, called a customer-managed key, it starts on your side. Create it in your own key management service first. After it exists, return to the Data retention page and register it with Anthropic under **Encryption keys**. The key is optional for EFS, whereas the bucket is required.